The interview-prep skill in Anthropic's human-resources plugin defines the first three of its interview design principles as follows. "Structured" means that all candidates for a role get the same questions. "Competency-based" means that questions are mapped to specific skills and behaviors. "Evidence-based" means that the interview uses behavioral and situational questions.